**Q: There are three announcement channels in our Slack that matter to me maybe twice a month, and I'm tired of skimming them. Can Claude do that for me?**

Yes. Claude Tag can watch channels you don't follow and post in your own channel when something is relevant. Paste a message like this in your channel:

```text
@Claude watch #product-announce, #eng-announce, and #design-announce. Once a day, post here anything relevant to the billing migration. Skip days with nothing.
```

Two parts of the wording matter. Naming both the channels and the topic keeps the watch useful, and telling Claude to skip empty days keeps your channel readable. With this prompt you read at most one post a day instead of skimming three channels.